If a Zoom Video SDK React Native app fails the moment it tries to join a session, there are two places to look. One is the backend-generated session token, which may be invalid or expired. The other is a mismatch in the session fields, which are `sessionName`, `userName` and role type. This diagnosis is the opening branch of the "Fast Decision Tree" in the Video SDK React Native 5-Minute Preflight Runbook, shipped with the partner-built Zoom plugin for Claude.